A genealogy site offers an agent that follows a family name through parish and census records, calling a search tool over and over until the trail runs out. After the move from Claude Haiku 4.5 to Claude Haiku 5.5, the developer wants the agent to know how much room it has, so that a cheap lookup doesn't become an open-ended hunt.

One thing changed between these models: Claude Haiku 4.5 had context awareness tags injected for it, and Claude Haiku 5.5 does not. Code that counted on those tags no longer has them.

On Claude Platform, the way to hand Claude Haiku 5.5 an explicit budget for an agentic loop (a repeated cycle of tool calls and model turns) is task budgets. The feature is in beta, which the developer should factor into the release plan.